Under two screens is the recommended length for the file that Claude Code reads at the start of every session in a repo. That is the size of a cheat sheet, with room for build commands, architecture, and conventions such as "we use pnpm, not npm." The file is not meant to serve as project documentation. Its name is `CLAUDE.md`, and the `/init` command creates it.